Moving refusal handling to a cloud platform changes where the fallback logic lives. Amazon Bedrock, Vertex AI and Microsoft Foundry do not support the Claude API's server-side `fallbacks` beta parameter, and for Claude Platform on AWS it is absent from Anthropic's documentation. Falling back after a refusal is handled on the client side there, through middleware that the developer registers on the TypeScript client: `betaRefusalFallbackMiddleware`. A separate limit applies to batch jobs, where `fallbacks` is rejected by the Batches API.